# Incident review (example scenario): the queue grew while workers looked connected

**Platform:** Claude Models on Google Cloud (Anthropic managed)

**What happened.** A team moved the identity used by its self-hosted sandbox workers from `roles/claude.user` to `roles/claude.viewer`. The reasoning was that workers fetch their work with GET requests. After the change, no work items were picked up.

**Why the first checks passed.** The engineer tested these routes with the new role, and all of them succeeded:

```
GET /v1/environments/{environment_id}/work
GET /v1/environments/{environment_id}/work/stats
GET /v1/sessions/{session_id}/events
GET /v1/sessions/{session_id}/events/stream
```

The first two need only `environments.get`, which also covers reading the environment and one work item. The last two need `sessions.get`, the permission for reading a session, its event history and stream, its resources and its threads. The Viewer role holds both, and through `sessions.get` it can read the full event history of every session.

**Root cause.** The polling route returned HTTP 403:

```
GET /v1/environments/{environment_id}/work/poll
```

Polling is a GET, but it requires `environments.processWork`. This permission authorizes the worker actions: polling, plus acknowledging, updating, stopping and sending heartbeats for work items. Only the User and Admin roles include it, and it is distinct from `environments.update`.

**A second gap.** Polling was not the only thing lost. Running a session takes more than `environments.processWork`. For example, a worker needs `sessions.get` for the session and its events, `skills.get` to download the agent's skills, and `sessions.update` to send tool results. Viewer lacks `sessions.update`.

**Fix.** The team granted `roles/claude.user` again on the Google Cloud project. Both `roles/claude.user` and `roles/claude.admin` contain every permission that a self-hosted sandbox worker needs.